**Content rule for `status: "failed"`**

`status: "failed"` on a Claude API `tool_result` block says that the tool call has ended with an error. It places two requirements on the block's `content`: the content must be text, and it can't be empty. These requirements match those for `is_error: true`, which has the same meaning as `failed`. A valid failed result looks like this:

```json
{
  "type": "tool_result",
  "tool_use_id": "toolu_01",
  "content": "Job 12 stopped before the tests finished.",
  "status": "failed"
}
```